**Q: I want a bubble with one sharper corner, like a speech tail, from my Claude Code mod. What controls the bubble shape, and which number is which corner?**

Box properties control it. In the `style` object a mod passes to `$.theme.set` for the Desktop app's Code tab, they are `backgroundColor`, `radius`, `borderColor`, `borderWidth`, `shadow`, `fill`, and padding such as `padding` or `paddingTop`. `UserMessage`, `AssistantMessage`, and `ToolUse` accept them.

A four-value `radius` runs top left, top right, bottom right, bottom left. This style gives your messages a tight bottom right corner and Claude's replies a tight bottom left one:

```javascript
const style = {
  UserMessage: { radius: [18, 18, 4, 18], padding: 12 },
  AssistantMessage: { radius: [18, 18, 18, 4], padding: 12 },
}
```

The Code tab needs Claude Code v2.1.329 or later.